The `organization_ids[]` parameter narrows an Activity Feed request in Anthropic's Compliance API to the organizations it names, and in doing so it leaves out activities that belong to an account. A client that wants an organization's sign-ins and sign-outs should take a different route and call the feed with a key that is restricted to that organization.